"Revoke an unused certificate" is the procedure that removes the old certificate authority (CA) after a Claude Enterprise MCP tunnel switches to a CA that setup added. Start it only when the tool call test passes. The procedure has you list the CAs that the tunnel's installs use, and the old CA is the one missing from that list. Research preview tunnels can follow it only on release 3.0.0 or later.